Kwame opens about ten pull requests a week and pastes `@claude steward mute` into each one to cut down on status notes. He would rather set that preference once.

The notes come from PR Steward, the Claude Code agent that works on the GitHub pull requests you open. To mute it on all of them, Kwame goes to **PR Steward** in **Settings > Code** on claude.ai and turns on the **Mute Steward's progress comments** switch. A muted PR Steward keeps working and skips most comments that only report progress.

Three details matter:

* The switch doesn't show while the **Off** option is selected, so he would have to select another option first.
* The mute begins the next time PR Steward starts on a pull request.
* PR Steward stays muted even after Kwame comments `@claude steward unmute`.